Tenant restrictions in Claude for Government apply at sign-in as well as on later requests. The feature checks a user's tenant against the allowlist that the agency's proxy sends in the `Anthropic-Allowed-Tenant-Ids` header. A user who signs in to a tenant that is not on the allowlist sees the refusal at the sign-in screen, rather than after authentication completes.